A frontend developer at a fitness brand has been given design mockups for the sign-up screens and must build them in React while keeping the company's Descope flow underneath. Descope calls this approach "Bring Your Own Screen," or BYOS, and the Descope plugin for Claude has a skill for it, `descope-byos-builder`. The skill is for building React BYOS custom UI on top of a Descope flow. It works from the flow's JSON, which it can get in two ways. When the Descope MCP Server is connected, it reads the JSON through that server. Otherwise it reads from Console exports. The developer has no MCP Server connection yet, so he supplies the flow JSON exported from the Console.